At a catering company, Omar's agent has saved notes about client preferences, yet nothing tells the agent what those notes cover. Omar keeps explaining it by hand at the start of each session.

The optional `description` of a Claude API memory store (a beta container for agent memories) handles this. It is free text of up to 1,024 characters about what the store contains. When the store is attached to a session, the text is included in the agent's system prompt, so Omar should word it to be useful to the agent. He sends it in the body of `POST /v1/memory_stores`:

```json
{
  "name": "Client preferences",
  "description": "Menu choices, portion sizes and venue notes for repeat catering clients."
}
```

If he leaves `description` out, responses return it as an empty string.